`IMeetingChatController` is the interface through which the Zoom Meeting SDK provides its chat API, according to the Windows chat example in the Zoom plugin for Claude (anthropics/knowledge-work-plugins). With it, an app can send messages to all participants or to specific users, receive incoming chat messages, apply rich text formatting (bold, italic, links, colors), handle file transfers and support threaded conversations.